**When I list Managed Agents sessions on Amazon Bedrock, can I cut it down to just the ones I started myself?**

Yes. Add `created_by_me=true` to the beta List Sessions request, and the endpoint returns only sessions that the caller created:

```
GET /anthropic/v1/sessions?created_by_me=true
```

The parameter defaults to false, so this restriction is off unless you turn it on. You can also get the same information without filtering: every session in the `data` array carries its own `created_by_me` boolean. That field is true when the caller making this list request created the session and false otherwise, so its value depends on who is asking.